**`usage` on a cache hit for a system message**

`usage` takes a recognizable form when a Claude Messages API request repeats a system message that an earlier call cached with `cache_control`, provided the cache lifetime has not run out:

- `cache_creation_input_tokens`: 0, since nothing new is written
- `cache_read_input_tokens`: the token count of the entire cached system message
- `input_tokens`: the user message alone, as on the first request